**`$CLAUDE_CODE_REMOTE` (Claude Code hooks)**

`$CLAUDE_CODE_REMOTE` is an environment variable that tells a hook where Claude Code is running. Its value is `"true"` in remote web environments, and in the local CLI it is not set at all. Hook handlers run with Claude Code's environment, so a command hook's shell script can read it directly.

```bash
if [ "$CLAUDE_CODE_REMOTE" = "true" ]; then
  echo "remote web environment"
fi
```